**`MEMORY_FILE_PATH` and the Memory MCP server entry**

`MEMORY_FILE_PATH` is the environment variable that gives the path of the `.jsonl` memory file for Memory, the knowledge graph-based Model Context Protocol (MCP) reference server. When configuring the server for Claude, set it in the `env` object of the `memory` entry under `mcpServers`:

```json
{
  "mcpServers": {
    "memory": {
      "command": "npx",
      "args": ["-y", "@modelcontextprotocol/server-memory@2.2.2"],
      "env": {
        "MEMORY_FILE_PATH": "/path/to/memory.jsonl"
      }
    }
  }
}
```

The `@2.2.2` pin should be updated when a security fix is released, and it does not cover dependencies.